Marcus teaches high school physics and has had Claude Max for months. He wants to build a small quiz generator that calls Claude, but he has only ever used the chat app and has no developer account. He can't picture where the money his plan includes for this would land.

The monthly API credits of Max, Ultra, and Team plans are deposited into a Claude Console organization, whose balance API keys draw from. Claiming means linking such an organization to the plan, and credits then go to that organization each month.

Having no organization yet isn't an obstacle. Marcus can create one during the claim flow on claude.ai, or set one up beforehand at platform.claude.com. He should link the one where the quiz generator will live, since a plan links only one organization and changing it requires contacting support.